**Two buckets, one saved page, missing files**

Imagine picking bucket A for a workspace's Sealed Safety Data and bucket B for its Transcripts and Safety Cases. The save can go through, yet bucket B might not get those files. Anthropic does inspect the chosen bucket at save time to see that it's set up for Transcripts and Safety Cases, and a refusal halts the entire save. To avoid the mismatch on Claude Platform, open the workspace's Data retention page and make **Safety Case and Transcript storage** name the bucket already chosen under **Sealed Safety Data storage**. Both settings belong to Enterprise Frontier Safeguards (EFS, in beta).